/handoff is a slash command in the Rootly plugin for Claude. It prepares one of two kinds of handoff: a Rootly shift handoff or an incident commander handoff. The plugin's marketplace listing describes /handoff by this task, whereas commands such as /action, /alert, /announce, /brief, and /cover are each listed as an alias for a named skill.